**I saw the Celayix plugin in the Claude marketplace marked "Verified". I'm assuming that means Anthropic has checked who the developer is. Is that right?**

That's right. The Celayix plugin, made by Celayix, shows "Verified" as its developer tier in the Claude marketplace. The marketplace explains the label this way: "Verified plugins come from developers whose identity Anthropic has verified." The definition is about the developer's identity, so for this plugin it tells you that Anthropic has confirmed who the developer behind the Celayix listing is. The plugin itself is for querying Celayix workforce management data such as employees, shifts and customers.